**Conversation check**

"Conversation check" is the Claude API reference's name for the prefix check on thinking blocks. A block's prefix is the content that came before it: `system`, `tools`, and every earlier message. Models with preserved thinking, such as Claude Sonnet 5.6 and Claude Fable 5.2, record a fingerprint of that prefix in the block's `signature`. When a failed check produces a 400 error, the message says that the failing block `is bound to a different conversation`.